`### Documents read at setup` is a table in the Claude for Manufacturing plant profile with one row for each file from onboarding Step 2. Its columns are File, Identified as, Fed and Status, and it exists so that a later run can tell where a value came from. The example in the plugin's contract file includes a document that could not be identified:

```markdown
| File | Identified as | Fed | Status |
|---|---|---|---|
| Fairview shifts 2026.pdf | Shift calendar | Step 4 | confirmed |
| QM-001 Quality Manual RevF.pdf | Quality manual | Steps 7, 8 | confirmed |
| scan_0412.pdf | Unidentified | - | on gaps list |
```